"How we Claude Code" is the title of a workshop on the schedule of the Code with Claude event. Jason Schwartz of Anthropic is the listed speaker, and the time slot is 10:00–10:45, which makes it a 45-minute session. Its subject is Anthropic's own practice: the workshop shows how the company's engineers actually use Claude Code day to day.